# Briefing: in-house counsel privilege by jurisdiction

**Subject:** How the privilege-log-review skill (litigation-legal plugin, Anthropic's claude-for-legal repository) treats communications with in-house lawyers.

**Position.** The skill regards in-house counsel privilege as jurisdiction-specific and contested, and has Claude check the jurisdiction before classifying such a communication as privileged. Its summary runs as follows.

- **US:** Generally privileged when made to obtain or provide legal advice and the attorney is acting in a legal, not business, capacity. That distinction is fact-specific and contested.
- **UK:** Generally recognized, but the "dominant purpose" test applies and the line between legal and commercial advice is scrutinized.
- **EU competition (DG COMP) proceedings:** Not privileged, under *Akzo Nobel Chemicals v. Commission* (C-550/07 P), in which the CJEU held that privilege covers only communications with independent external lawyers. In matters involving EU competition or state aid, in-house counsel documents are compellable.
- **Germany:** The Syndikusanwalt has a hybrid status. Privilege depends on the capacity in which the lawyer acted and whether the communication belongs to the "advocate" or "employee" role. Post-2016 registration rules changed the analysis.
- **France, Belgium and some other EU countries:** In-house lawyers may not be members of the bar, and their communications may have no privilege at all.

**Operating rule.** Claude must never call an in-house communication "confidently privileged" without stating which privilege regime applies. The ✅ "confidently privileged, no flag" tier is the one designed to bypass attorney review, so it is unavailable for in-house communications when the jurisdiction is non-US or the matter touches EU regulators. Everything in that group goes to 🟡 "flag for attorney review with jurisdiction note," and a litigation specialist in that jurisdiction should review before privilege is asserted.